**Q: A nightly PHP job has to print the ID of every message batch we have, not just the first 20. Is raising `limit` the answer?**

Iterate across pages instead. List methods in the Claude API are paginated, and the Anthropic PHP SDK attaches auto-paginating iterators to each list response, so you never request later pages yourself:

```php
$client = new Client();

$page = $client->beta->messages->batches->list(limit: 20);

foreach ($page->pagingEachItem() as $item) {
    echo $item->id, PHP_EOL;
}
```

`pagingEachItem()` walks the current page and every page after it, making additional network requests as needed. Looping over `$page->getItems()` would stop at the current page, which suits cases where that page is all you want.